**Timeline: widening access to knowledge, as told by Syracuse University's Jeff Rubin**

In Anthropic's customer Q&A on Syracuse University, Senior Vice President and Chief Digital Officer Jeff Rubin discussed what comes next for the university's use of Claude. His remarks can be arranged in order, from his childhood to plans still under way when he spoke.

**Late 1970s and '80s.** Rubin grew up with an encyclopedia. He called it "the boundary of what you could know about an aardvark or anything else."

**Later.** Google and Wikipedia arrived, and after them AI.

**At home, at the time of the interview.** With sons aged 20 and 18, Rubin said he no longer allows the words "I don't know" in his household. His reasoning was that there is no reason not to know, since people now have access to much more than any previous generation had.

**On campus, at the time of the interview.** Claude Code, Anthropic's coding tool, topped the requests coming from the Syracuse community every day. The university had just enabled it for IT staff as a pilot, and Rubin described the uptake as immediate.

**In progress.** Syracuse and Anthropic were working on a consumption-based licensing model, meaning one based on usage. The aim Rubin stated was for the whole university to be able to use whatever Anthropic releases, with no need to renegotiate whenever something new appears.